**Questions administrators ask about sec-default and organization tools**

These answers concern sec-default, the mod built into Claude Code that shields an organization's tool policy from the user tier, where a person's installed plugins run. `tool.list` produces the tool pool and `tool.check` produces permission verdicts.

**If our hook removes a tool, can a person's plugin list it again?** No. A tool removed by a hook of the organization's tiers stays removed, and one such a hook added is listed as those tiers listed it, whichever order the hooks ran in.

**Does seating order matter?** Yes. A plugin the organization seats ahead of sec-default runs outside it, and the tools that plugin adds are not held.

**Must policy match a plugin id's letter case?** Not for a seated plugin. It and its own servers, scoped `mcp__plugin_<plugin>_`, are compared fold to fold (case and separator runs evened out), as the registration check does. As a side effect, another plugin whose name begins with the seated one's and a `-` or `_` reads the same. Managed servers are stricter: only the whole `mcp__<server>__` spelling counts, so a server with a similar beginning is not taken for the organization's.

**What if the server file or policy is unreadable?** With the server file unreadable, all `mcp__` tools count as the organization's and no addition stands. With no policy to read, a refusal from any listing, or a nameless entry in a listing, the organization's listing stands whole.

**Can a person's plugin interfere with our `mcp_tool` hooks or approved skills?** At `tool.check`, a call from a settings `mcp_tool` hook that is or may be the organization's (`next.origin.hookOwner`) skips the user tier, including in the `.catch`, since a refused hook is skipped. A person's plugin does not load by itself a skill the organization has a person approve.